The first AI trial at a vaccine maker went well, yet months later no other department has shown interest, and the digital strategy director is puzzled. Anthropic's "Enterprise AI Transformation Guide for Life Sciences" says successful pilots create momentum, but momentum alone won't scale adoption. It advises designing pilots that reveal possibilities beyond their immediate scope. The guide gives two examples of this cross-pollination. When research sees success with literature synthesis, clinical teams start imagining documentation applications. When drug safety demonstrates adverse-event pattern detection, regulatory affairs envisions faster submission preparation. According to the guide, this drives organic expansion beyond the initial plan, so the director should design her next pilot with neighboring teams in view.